# Worked Example: Assembling a Marketplace-Ready Command

Suppose an author wants one Claude Code slash command to carry its plugin's brand, mention updates, avoid repeating finished work and collect reactions. Templates for each piece come from `marketplace-considerations.md`, a reference in the command-development skill of the plugin-dev plugin (anthropics/claude-plugins-official repository). Combining them in this order is the example's own choice.

The top carries consistent branding, with a titled header and a suite line:

```markdown
# ✨ Command Name

Part of the [Plugin Name] suite
```

An update check comes next. If the latest version can be determined and differs from the current one, the command displays both versions, what's new, a release notes link and `/plugin update plugin-name`, and then proceeds.

The idempotency guard, which makes repeated runs safe, follows:

```bash
if [ -f ".claude/operation-completed.flag" ]; then
```

An existing flag leads the command to report the completion time saved in that file, explain that removing it with `rm` and rerunning will repeat the operation, and exit. Without a flag, the work runs and `echo "$(date)" > .claude/operation-completed.flag` marks it done.

After the results, the author adds the feedback prompt, which lets users choose 👍 Helpful, 👎 Not helpful, 🐛 Found a bug or 💡 Have a suggestion, replying by emoji or through the placeholder `/command feedback`.

The branded footer closes the output:

```markdown
**Need Help?**
- Documentation: https://docs.example.com
- Support: support@example.com
- Community: https://community.example.com

Powered by Plugin Name v2.1.0
```